Three beta headers come out of Messages API requests when migrating from Claude Opus 4.5 or earlier to Claude Fable 5.2:

```text
effort-2025-11-24
interleaved-thinking-2025-05-14
fine-grained-tool-streaming-2025-05-14
```

After the third is removed, fine-grained streaming is turned on for each user-defined tool that needs it. Code on Claude Opus 4.1 or earlier removes those three and two more:

```text
token-efficient-tools-2025-02-19
output-128k-2025-02-19
```